**Q: If I never see the text, surely I'm not charged for it? Our Claude API calls use server-side fallback without streaming.**

You are charged for it. Server-side fallback (beta) retries a refused request on another model, and the first model may have produced some output before it declined. A non-streaming response leaves that partial output out, so your application never receives it. The billing rule for an attempt that declined partway through its output still applies: the attempt is billed, and the omitted output is included in the charge, at the prices of the model that wrote it.

To see how much was written, look at the declined attempt's entry in `usage.iterations`, which records each attempt. The top-level `usage` won't show it, because those counts describe only the attempt that produced the returned message.